Hana buys produce for a restaurant group. Each morning an agent reviews a supplier price sheet, but the sheet is a bare table, and she wants to tell the model what it is and that the prices are per case.

The `anthropic_beta_deployment` resource of the Anthropic Terraform provider lets her do that inside a `document` block of a `user_message` initial event, one of the events sent to a session right after it is created. The block has three optional attributes: `source`, where the document data comes from; `title`, the document's title; and `context`, additional context about the document for the model.

```terraform
document = {
  title   = "Supplier price sheet"
  context = "Prices are per case, not per kilogram."
  source  = { url = { url = "https://example.com/prices.pdf" } }
}
```

Her note about cases belongs in `context`.